Every Monday someone at a running-shoe brand pastes fresh notes on rival brands into the middle of a long Claude prompt, sometimes overwriting the formatting instructions by accident. The developer wants the fixed wording separated from the weekly input.

A prompt that constrains Claude with an example can be written as a template. Anthropic's market-intelligence prompt opens with the role and task, marks the input's place with a `{{DATA}}` placeholder inside `<data>` tags, and follows it with the sample format:

```text
As a Market Intelligence AI, your task is to analyze data about our competitors. Here is our competitor data:
<data>
{{DATA}}
</data>

Output following this example format:

<competitor>
  <name>Rival Inc</name>
  <overview>A 50-word summary.</overview>
  <strategy>A 30-word strategic response.</strategy>
</competitor>
```

The sample here is shortened; Anthropic's also has a `<swot>` block. The brand's code swaps the week's notes in for `{{DATA}}`, and a closing line names the companies to analyze.